Marek, a backend engineer at a travel agency, is tidying a colleague's Python script that lets Claude look up capabilities on demand. One argument in the API call looks like a leftover, and he is about to delete it. The script follows the Claude Cookbook recipe "Tool search with embeddings" (November 24, 2025), and the argument sends the beta header `anthropic-beta: advanced-tool-use-2025-11-20`. The recipe marks this header as important because it enables tool definitions in tool results, which is how its `tool_search` tool hands newly found tools to Claude. Marek should keep it. In the Python SDK it goes to `messages.create` through `extra_headers`:

```python
response = claude_client.messages.create(
    model="claude-sonnet-5-5",
    max_tokens=1024,
    tools=TOOL_LIBRARY + [TOOL_SEARCH_DEFINITION],
    messages=messages,
    extra_headers={"anthropic-beta": "advanced-tool-use-2025-11-20"},
)
```

`TOOL_LIBRARY` holds the application's tool definitions, and `TOOL_SEARCH_DEFINITION` defines the search tool.